The `inference_geo` parameter, which sets where Claude's inference runs, requires Claude 4.6 or later. The supported models are:

- Opus: `claude-opus-4-6`, `claude-opus-4-7`, `claude-opus-4-8`, `claude-opus-5`, `claude-opus-5-5`, `claude-opus-5-6`
- Sonnet: `claude-sonnet-4-6`, `claude-sonnet-5`, `claude-sonnet-5-5`, `claude-sonnet-5-6`
- Haiku: `claude-haiku-5-5`
- Fable: `claude-fable-5`, `claude-fable-5-1`, `claude-fable-5-2`
- Mythos: `claude-mythos-preview`, `claude-mythos-5`, `claude-mythos-5-1`, `claude-mythos-5-2`

Earlier models return a 400 error if the parameter is included.